Before a clinical trial protocol can be drafted, the later steps need a shared record of what is being tested. In Anthropic's anthropics/healthcare repository on GitHub, that record is a metadata file built from details the user supplies about a device or a drug, and all subsequent steps draw on it. Collecting those details and creating the file is the job of the Clinical Trial Initialization Skill, found at `references/00-initialize-intervention.md` within the clinical-trial-protocol skill.